# Migration note: rendering progress after moving to `between_tools` on Claude Sonnet 5.5

Claude API integrations that run with thinking off switch to the lowest thinking setting on Claude Sonnet 5.5, which skips up-front thinking and is accepted at `high` effort or below:

```text
thinking: {"type": "between_tools"}
```

The move also affects the display layer. Claude Sonnet 5.5 writes notes for the user between tool calls, describing its latest finding and its next step. A remark of one or two sentences arrives as a `text` block. Anything longer arrives as a progress-update `thinking` block. A renderer written only for `text` blocks therefore skips the longer notes.

**Step 1: update the renderer.** Display every `thinking` block that contains text. Under `between_tools`, each progress-update block comes back with its summary already filled in.

**Step 2: keep the `thinking` object minimal.** With `between_tools`, `type` is the only field allowed. Adding `display`, or any other field, makes the request fail with a 400 error.

**Step 3: handle adaptive-thinking requests separately.** Some requests may use adaptive thinking instead, for example those at `xhigh` or `max` effort, where `between_tools` is rejected. At the default `thinking.display`, their progress-update blocks have empty text, so a long agentic turn can appear silent. This matters most in chat interfaces and similar products where someone watches the work live. For these requests:

- Set `display` to `"updates"`. The field is `display_` in the Ruby SDK and `Display` in the C# and Go SDKs.
- Add the beta `thinking-display-updates-2026-08-18` to the `anthropic-beta` header.

A shared request builder has to branch on the thinking type, so that `display` is attached to adaptive requests only. The rendering rule from step 1 serves both paths.